The `az keyvault show` pre-check reports whether an Azure Key Vault suits Claude's customer-managed encryption keys (CMEK):

```bash
az keyvault show --name <your-vault-name> \
  --query "{sku:properties.sku.name, rbac:properties.enableRbacAuthorization, purge:properties.enablePurgeProtection, pub:properties.publicNetworkAccess, net:properties.networkAcls.defaultAction, ipRules:properties.networkAcls.ipRules, uri:properties.vaultUri, tenantId:properties.tenantId}"
```

Expect `true` for both `rbac` and `purge`. `pub` must be `"Enabled"`, as private endpoints aren't supported. `net` passes as `"Allow"`, or as `"Deny"` when `ipRules` includes Anthropic's outbound IP addresses. If the key will be AES, `sku` must read `"premium"`. Copy the `uri` and `tenantId` values from the output.